**`output_config.effort` on a `fallbacks` entry**

`output_config.effort` on a Claude Messages API `fallbacks` entry takes `low`, `medium`, `high`, `xhigh` or `max` for that substitute model's attempt. With the `server-side-fallback-2026-07-01` beta header, leaving it out uses the request's `effort` when the fallback model supports that level with the attempt's `thinking`. The attempt runs at the fallback model's default effort if the request sets no `effort`, if the model doesn't support the level, or if the entry sets `effort` to `null`.

```json
{
  "fallbacks": [
    {"model": "<substitute model>", "output_config": {"effort": "medium"}}
  ]
}
```